Decision Guide: Does the Spinach AI Plugin for Claude Fit the Job?

Do you have meeting history in Spinach AI? The plugin exists to connect Claude to that history, so this is the first thing to check. Its entry in the Claude marketplace on claude.com calls Spinach AI "the system of action for conversation data."

Is the goal to write something based on meetings? The listing says that meeting context can be used to draft follow-up emails, project updates and strategy documents, and that this happens without leaving the chat. If the document you need is one of those three, it matches a use that the listing states outright.

Is the goal to look something up? The listing also covers that case. It says users can ask Claude about recent discussions, recall particular project details and follow tasks that remain open, drawing on the summaries, key decisions and action items from team syncs.

Do you need to know which tools Claude gets? The plugin provides three, named TestConnection, Search and Fetch. The marketplace entry lists only their names, so details such as their inputs have to be confirmed some other way before you rely on them.

If the answers point toward Spinach AI, the listing page has an "Add to Claude" link, which opens in a new tab.